Claude API batching stacks with prompt caching, the feature that stores a prompt prefix (a cache write) and reuses it on later requests (a cache read). The batch discount is 50% and covers every token in the request, so cache writes and cache reads are discounted along with everything else. One limit applies: requests inside a batch run concurrently, and cache hits among them are best-effort. A cost estimate for a batch should not assume that every request will read from the cache.